**`VTE_VERSION`: checking the terminal library for Claude Code**

The `VTE_VERSION` variable helps when stray `>0q` or `>4m` text persists after you update Claude Code to v2.1.301 or later. Print it from the terminal's shell:

```bash
echo $VTE_VERSION
```

On a VTE-based terminal, a number below `5300` indicates a VTE library older than 0.53. In that case, update the terminal or replace it so that you have VTE 0.53 or later.